When a portfolio register and a connected IP management system disagree, one of them has to prevail, and in Anthropic's ip-legal plugin "the system of record wins." With Anaqua, CPA Global or a similar system connected, Claude is told to fetch the newest docket, compare it against the register and flag each mismatch. The register is then brought into line with the system, and entries found only in the register are pointed out. This reconciliation is the IP management system sync sub-mode of `/ip-legal:portfolio --update` in the claude-for-legal repository.